**Layers of protection for a real browsing session**

Three layers limit where the browser can go: a URL policy that turns down unneeded `navigate` URLs, request interception in your driver using identical rules, and container egress policy for traffic the driver never observes. Files get their own layer, since uploads and downloads should be confined or uploads kept off. Consequential actions go behind `confirm`, an approval callback. Finally, the browser host is isolated per session in a dedicated container or VM. Together these are the six safety steps for Claude's SDK browser toolset (beta, Python and TypeScript), required before using anything beyond a throwaway browser.